**Q: Can I test Claude for free first, or do I have to bring over my data from my old AI right at the start?**

You can test it first. Anthropic's memory import page for Claude says, "You can try Claude on the free plan, import your memory when you're ready, and see for yourself." Importing memory here means bringing your preferences and context from another AI provider into Claude, and the timing is left to you. When you decide to go ahead, you paste a prompt provided by Anthropic into a chat with the other provider, then paste the results into Claude's memory settings so that Claude updates its memory.